If your Claude Code traffic goes through a Claude apps gateway with spend limits, your status line can display the limit that applies to you. Two conditions hold: Claude Code must be v2.1.251 or later, and the session must have received its first API response. The data then appears in the status line JSON under `rate_limits.spend_limit`. Because it can be absent, read it with a fallback:

```bash
jq -r '.rate_limits.spend_limit.used_percentage // empty'
```